**Editing by old text and new text**

To change a value on one line of a file, Claude can quote the existing text and supply its replacement. The quoted text, sent as `old_str`, must be identical to what the file contains, down to whitespace and indentation. The replacement travels in `new_str`, and `path` identifies the file.

```json
{"command": "str_replace", "path": "settings.py", "old_str": "retries = 3", "new_str": "retries = 5"}
```

In the Claude Messages API this precise edit is the `str_replace` command of the text editor tool, `str_replace_based_edit_tool`.